**`CLAUDE_CODE_USE_POWERSHELL_TOOL`**

`CLAUDE_CODE_USE_POWERSHELL_TOOL=1` gives a Claude Code session the PowerShell tool where it would otherwise use Git Bash. This matters for claude.ai and Console accounts on Windows with Git Bash installed: when feature-flag fetching from Anthropic is off, they don't get the PowerShell tool by default, and shell commands are routed through Git Bash. On Windows without Git Bash, the PowerShell tool stays on with fetching off.

```powershell
$env:CLAUDE_CODE_USE_POWERSHELL_TOOL = "1"
claude
```